The Checkatrade plugin for Claude, which finds local tradespeople in the UK, needs two things from a user: a valid UK postcode and a description of the job written in plain English. It does not ask for an account, a sign-up or a login. A user with a dripping tap, for example, would give Claude their postcode and say that the tap needs fixing.